Picture a Google Cloud project that was linked to an Anthropic organization first and got Claude Models on Google Cloud (Anthropic managed) afterward. The project now has a new Claude Platform organization to connect. The same happens when Claude Platform on AWS is set up in an AWS account that is already linked. Connecting the new organization creates a link that you can't reverse on your own, so go through the check for reasons to wait beforehand. The operation that verifies the account again and makes this connection is called a refresh.